Three procedures exist for replacing the certificate authority (CA) of a Claude Enterprise MCP tunnel, and the deployment settings tell you which applies.

| You supplied | Helm values | Docker Compose `setup` service | Procedure |
| --- | --- | --- | --- |
| No certificate | Neither `caSecret` nor `serverCertSecret` | `--register-ca` | Replace the CA that setup created |
| A CA and its key | `caSecret` | `--ca-dir` | Replace your own CA |
| A server certificate | `serverCertSecret` | None | Replace the CA of your server certificate |